**Rebuilding the tree of nested subagents in a Claude Code run**

Subagents can start further subagents, and a program reading Claude Code's `stream-json` output can map who started whom. It follows `parent_tool_use_id`, which on a nested subagent's messages is the ID of the Agent or Skill tool call that launched that run. Messages from all nesting levels, whether from Agent-tool subagents or forked skills, are forwarded once `--forward-subagent-text` or `CLAUDE_CODE_FORWARD_SUBAGENT_TEXT` is enabled. Version 2.1.275 is the minimum for seeing subagents that a forked skill spawns, or forked skills begun within a subagent or another forked skill.